Anyone able to read your organization's Access Transparency transparency log (beta) can read the events themselves in plaintext. The Compliance API therefore puts every transparency log endpoint behind the scope of the Activity Feed, the feed that serves those events. The plaintext is found in entry bundles, which carry each event's canonical bytes and are fetched with `GET /v1/compliance/transparency_log/tile/entries/{index}`.